**Q: Does the ai-governance-legal policy-starter skill say what must happen before we adopt the draft?**

Its draft AI usage policy ends with an adoption checklist. Claude is told to pull the items from the governance team and escalation section of the practice profile (the plugin's record of your team's setup), not to invent them. Typical items are review by the GC or managing partner, by IT/security, and by HR for enforcement and training sections, plus board or executive committee approval if required. The list also covers drafting training materials and an announcement, setting an effective date, and calendaring a review cadence, with annual noted as typical. A final item adds the policy to the practice profile's `## AI policy commitments` section once adopted.